**More advisor calls, some of them unnecessary**

A task that would have wrapped up in two turns may end up consulting the advisor model anyway once the executor model is told to do so. That is the cost of a higher call rate. Two adjustments address it when easy and hard tasks share a pipeline. Delay the reminder until the third assistant turn, so two-turn tasks are already complete, or send it only when a complexity signal you already have marks the task as demanding. Both tune the mid-conversation nudge for the Messages API's beta advisor tool; the delay means setting your loop constant to `NUDGE_TURN = 3`.